An operations manager tests a new intake workflow with a prospect who has an unusually large number of account files. She worries that if one of the helper agents fails partway, that statement will quietly drop out of the results.

Anthropic's Claude for Financial Advisors plugin addresses this in its prospect-intake skill, which normally sends each file to its own `statement-extract` subagent. The skill names three cases where Claude must read the file inline itself: the dispatch errors, the dispatch is refused because the concurrent-subagent limit is reached, or the result hasn't come back by the time Claude would otherwise end its turn. Claude then extracts that file by hand to the same schema the subagents use, covering account type, holdings, fees, statement date and restrictions. The instruction is explicit: "never end your turn with a file outstanding."